Most commonly, an Azure-side failure of an Azure Kubernetes Service (AKS) token exchange with Anthropic comes down to a disagreement between the Microsoft Entra token and the Workload Identity Federation configuration. The token may live longer than `max_jwt_lifetime_seconds` permits, lack a claim the federation rule expects, or carry an `iss` or `aud` that differs from `issuer_url` or `audience`. All four show up in the token's claims. So once the Claude Console's authentication history page has supplied the deny reason, decode the Entra-issued token and test each one.